AssemblyAI integration, Anthropic AI and production-ready config management all appear in one of Zoom's official samples for the Meeting SDK on Linux. That project is based on TOML and comes with a command-line interface and Docker Compose. The Zoom plugin's `meeting-sdk/linux` skill refers to it as the Headless Sample, and its GitHub repository is zoom/meetingsdk-headless-linux-sample.